At a property-management software company, one shared cloud account holds buckets for photos, backups and logs. An engineer adding an Amazon S3 bucket for Claude's safety data wonders whether to drop it into that account or request a fresh one.

For customer-owned storage in Enterprise Frontier Safeguards (EFS, in beta), which keeps a workspace's Sealed Safety Data in the customer's bucket, Anthropic recommends a dedicated cloud account. The recommendation has two parts. The account should hold only this bucket, and no other Anthropic organization should have used it for customer-owned storage.

A fresh account meets both conditions, so that is the recommended request to make. If a sister team with its own Anthropic organization offers an account that it already used for this feature, that account falls outside the recommendation. A dedicated account is not mandatory, though: the engineer can also use an account that holds other buckets.